Every few minutes Dana returns to her terminal to find that Claude Code has declared the invoice fix finished, and every few minutes she types "some tests still fail, keep going." She leads a small payments team and has other things to do.

The `/goal` command in Claude Code replaces that routine. It sets a completion condition: Dana describes what "done" looks like, and Claude keeps working across turns until a fast evaluator confirms the condition is met. Claude does not stop the first time it thinks it has finished.

One constraint decides how she words the goal. The evaluator only reads the transcript, so the condition has to be checkable from output Claude actually produces, such as the results of a test run. "All invoice tests pass" qualifies. A condition that never shows up in the transcript, like "customers are happier with invoices," does not.